**Q: Retroactive? We sent prompts to the Claude API before enrolling in Access Transparency.**

Not guaranteed. Access Transparency covers human access by Anthropic personnel to content written to the Claude API on or after your enrollment date. For prompts and responses written earlier, an `anthropic_access` event might still appear in your Compliance API Activity Feed when someone views them, but Anthropic makes no promise that it will. In practice, an event about an older message is possible and is not an error, while the absence of events for older messages doesn't establish that nobody viewed them. Treat the enablement date as the start of reliable coverage, and allow for a delay of up to 2 hours between enabling the feature and your content being covered.